**Worked example: following one player action through a Zoom Meeting SDK integration in Unreal**

Suppose a developer has built an Unreal app on the Zoom Meeting SDK and wants to trace what happens after a player does something in the interface. The Unreal architecture page in the Meeting SDK skill of the partner-built Zoom plugin for Claude (GitHub repository anthropics/knowledge-work-plugins) gives a reference flow that can be walked stage by stage.

1. The trace starts at Unreal Gameplay/UI. Player actions feed this stage, so the player's input enters here.
2. Unreal Gameplay/UI calls the Unreal Wrapper, the Unreal-specific stage that sits between the app and the SDK. The signals that come out of it are wrapper events.
3. The wrapper passes the call on to the Meeting SDK Core, which produces native callbacks.
4. Zoom services are the last stop, reached from the Meeting SDK Core. What they produce is meeting state.

With the path written out, the developer can label each observation by the stage that produced it. A wrapper event is attributed to the Unreal Wrapper, a native callback to the Meeting SDK Core, and meeting state to Zoom services.

The two middle stages are the subject of the architecture page's key concept, which is to always separate wrapper behavior from core SDK behavior. Wrapper behavior is Unreal-specific. Core SDK behavior follows native reference semantics. In the trace above, the developer therefore keeps notes on step 2 apart from notes on step 3, treating the first as wrapper behavior and the second as core SDK behavior.